A team writing its first triage playbook may want to see what a mature one looks like. Its own version will begin thin and fill out through pull requests as lessons logged in `lessons.md` are promoted into it. To show the shape reached after a quarter of incidents, the On-Call Kit in the anthropics/oncall-kit repository ships `skills/triage/references/deploy-rollout.md`. None of the incidents it cites, from INC-133 to INC-158, really happened: they belong to the kit's invented webshop-CI setting and are placeholders to be swapped for the team's real history.